# Review of a misnumbered MCP SEP pull request

This hypothetical review applies the Model Context Protocol (MCP) rules from SEP-1850, accepted on 2025-11-28. A SEP is a numbered MCP proposal. SEP-1850 is a historical record that does not reflect later changes. Suppose a contributor discussed an idea in GitHub issue #2001, then opened pull request #2050 with this file:

```text
seps/2001-my-proposal.md
Header: SEP-2001
Header: PR: #2001
```

**Comment 1: the location is right.** SEP-1850 replaced the GitHub Issues-based process with pull requests, and markdown files became the canonical way to author, review and accept SEPs. Each one lives at `seps/{NUMBER}-{slug}.md` in the MCP specification repository, and the `seps/` directory is the single source of truth for all SEPs.

**Comment 2: the number is wrong.** A SEP's number is always the number of the pull request that introduces its file. Here that is 2050, and the issue number 2001 plays no part. Tying numbers to pull requests removes manual bookkeeping.

**Comment 3: use the placeholder at the start.** Before a pull request exists, its number is unknown. The draft should have begun as `seps/0000-my-proposal.md`, with `0000` as the placeholder, and been submitted in a pull request along with any supporting materials.

**Requested change.** The pull request number is now known, so amend the commit to rename the file and correct the header:

```text
seps/2050-my-proposal.md
Header: SEP-2050
Header: PR: #2050
```